**Q: I'm starting the Python MCP server tutorial and ran the `uv` installer, but my shell doesn't recognize the `uv` command. Did I miss a step?**

Possibly the last one: the terminal has to be restarted after installation so that the `uv` command gets picked up. Close it, open a new one, and try again.

It is also worth confirming that you ran the installer for your platform. The Model Context Protocol (MCP) Python server tutorial uses this on macOS/Linux:

```bash
curl -LsSf https://astral.sh/uv/install.sh | sh
```

On Windows it uses this:

```powershell
powershell -ExecutionPolicy ByPass -c "irm https://astral.sh/uv/install.ps1 | iex"
```

Once `uv` is available, the tutorial uses it to create the project, make the virtual environment and install the Python MCP SDK.